# Two clocks and a position: ordering Access Transparency events

An Access Transparency event records an Anthropic employee's view of covered content. Events arrive as the `anthropic_access` activity type on the Compliance API Activity Feed, and this request selects them with `activity_types[]`:

```bash
curl --fail-with-body -sS -G \
  "https://api.anthropic.com/v1/compliance/activities" \
  --data-urlencode "activity_types[]=anthropic_access" \
  --data-urlencode "limit=50" \
  -H "x-api-key: $ANTHROPIC_COMPLIANCE_ACCESS_KEY" \
  -H "anthropic-version: 2026-10-21"
```

Three fields say when or where an event falls. Take an activity whose unique `id` is `activity_013b013744txqZtFHLUaRqLr`:

| Field | Example value | Meaning |
| --- | --- | --- |
| `accessed_at` | `2026-06-08T17:12:06.478035Z` | When the access occurred |
| `created_at` | `2026-06-08T17:12:09.812446Z` | When Anthropic recorded it |
| `transparency_log_leaf_index` | `41` | Position in the transparency log |

Both timestamps are RFC 3339 strings. The access time might be earlier than the moment the activity becomes visible in the feed. An event usually shows up shortly after `created_at`, but it can lag, so a query made right after an access may not include it yet.

Date-range filtering uses `created_at.gte` and `created_at.lt`. Those filters, pagination, and the envelope fields `has_more`, `first_id`, and `last_id` are shared with the rest of the Activity Feed.

The leaf index is an integer, not a time. It locates the event in the organization's transparency log (beta), an append-only, signed record. Counting starts at zero, so `41` is the forty-second position. The field is present whenever the event has a leaf and absent otherwise.